# Worked Example: A Second-Quarter Voice of Customer Brief with Claude Cowork

A product manager has a roadmap review coming and a quarter of unread feedback. She follows the Claude Academy use case "Feedback synthesis to prioritized themes," a Claude Cowork workflow of roughly 10 minutes that ends in a one-page Voice of Customer brief with each theme quantified and quoted.

She begins by dragging her material into one folder on her machine, `Product / voc-q2`: the NPS verbatim export, the support ticket CSV, the sales call snippets and six interview transcripts. She points Claude at it as the working folder, which is both where Claude reads the sources and where it will write the brief. An earlier brief that she liked goes into the folder too, so that Claude matches its structure and voice.

Her prompt asks Claude to cluster the feedback into themes and includes these two instructions:

```
pull the best verbatim for each, flag which map to a Linear roadmap item versus net-new
```

The first clause asks for one customer quote per theme. A single well-chosen line does more in a roadmap review than a wall of evidence, so Claude selects the strongest and links the others beneath it. The second clause compares the themes with the existing plan in Linear, so the brief comes back already divided into themes that validate what the team planned and themes that the plan missed.

She also appends "flag anything you're not confident about." When the draft appears in the folder, those flagged points are where she starts her review.